Gareth's marketing agency lets staff type whatever they like for the "client" label on Claude projects. Spellings have drifted, so he tries to load the official client names by script. Each call fails with a `400` and the error code `tag_key_not_list`.

The Add Project Tag Value endpoint of the Claude Admin API (beta, for eligible Claude Enterprise organizations) works on project tag keys that have a list of values. Gareth's key has `allow_any_value` set to `true`, meaning it accepts any value. For such a key the API neither lists values nor adds them, and `tag_key_not_list` is the answer.

The fix is a settings change: an owner can switch the key to a list in claude.ai's settings. After an owner does that for the "client" key, Gareth can rerun his script against `POST /v1/organizations/apps/project_tag_keys/{project_tag_key_id}/values` to add the official names.